**One model entry stops covering a second model**

An AI platform lead listed `claude-opus-5` in the `inferenceModels` setting of a third-party (3P) Claude Desktop deployment, and staff were also able to use `claude-opus-5-5`. After an update, the second model is no longer allowed.

Claude Desktop v5.1231.0 (2026-11-10) changed each model ID in `inferenceModels` to allow only the version it names. An entry of `claude-opus-5` therefore no longer also allows `claude-opus-5-5`. If he wants staff to have both, he lists both IDs.

The same release brought a second rule that he should check. On the Claude API, a list containing only retired Opus 4 or 4.1 models no longer starts sessions, so the list needs a current model.